**Textbook passage: retention and eligibility when a tool call stays open**

A slow custom tool on the Messages API can be made async: the application's first `tool_result` for the call has `status: "running"`, and the call counts as running until its final result is in `messages`. The API reads a call's state only from the conversation, while the application does the work and tracks what is still open.

The data handling terms of async tools are scoped by what a request contains. They cover requests to `/v1/messages` that use the wait tool (the tool that Claude calls when it has nothing else to do or say until a result arrives) or that include tool results marked `status: "running"`.

For such requests, the two programs give different answers:

| Program | Async tools |
| --- | --- |
| Zero data retention (ZDR) | Eligible, with restrictions for Covered Models |
| HIPAA | Not eligible |

Neither row can be inferred from the other. A request may qualify for ZDR and still fall outside HIPAA eligibility.

The ZDR row has a further boundary, which is the message threads feature. In a conversation that uses no message thread, async tools contribute no storage of their own. A message thread is not ZDR eligible, and once async tools are used on one, the retention that governs is the thread's. That retention extends over the entire conversation, and calls that are still running are part of what it covers. A running call on a thread therefore gets no separate treatment from the messages around it.